# Decision guide: what to do at each point in a Linked billing token's life

In Claude Platform Linked billing (Claude Platform OAuth beta), a back end refreshes each customer's OAuth tokens and may hand the access token to an agent's sandbox. These are the choices that come up along the way.

**You are building a refresh request.** Leave `scope` out. Load the client assertion, the JWT that authenticates your app, from its file again instead of reusing the copy from an earlier refresh.

**You are about to write a token to the sandbox.** Compare the current time with the token's `expires_at`. Write the token only if more than 30 seconds remain. The destination is `<config_dir>/credentials/<profile>.json`, and the Python body looks like this:

```python
body = {"type": "oauth_token", "access_token": token, "expires_at": expires_at}
```

**The agent gets a `401` shortly after a refresh.** This is expected when the request carried the earlier token, which is rejected within a few minutes of the refresh. The client can read the credentials file again and repeat the request. If you use the TypeScript or C# SDK on its own, the request fails, so send it a second time and the new token is used.

**A suspension has ended and a connection is on hold.** A hold is a flag your refresh code stores to stop a possibly used refresh token from being sent again. Read the stored reason. With `invalid_grant`, clear the hold. With `lost`, leave it set.

| Language | Flag | Reason field |
| --- | --- | --- |
| Python | `on_hold` | `hold_reason` |
| TypeScript, Java, PHP | `onHold` | `holdReason` |
| C#, Go | `OnHold` | `HoldReason` |